A photography studio owner wakes up to find that her website's contact form logged dozens of submissions overnight, most of them looking alike. She wants to know what Claude does with such a pile.

In the speed-to-lead skill of Anthropic's Small Business plugin, volume anomalies always stop and ask the owner, in every mode, because a broken web form or a bot can produce dozens of submissions. The skill's gotchas file warns that a burst of replies from the owner's domain (its example is 32 in one hour) destroys their sending reputation and hits their real customer mail for months afterward.

The file's model message is:

```
32 inquiries overnight, 6x normal, 19 near-identical. Looks like a form loop
or a bot. I haven't replied to any — want me to send the 3 that look real?
```